Paying for tokens consumed, with no seat licenses, is what an organization can expect when its Claude desktop app runs inference through its own cloud provider. The bill comes from that cloud provider and reflects token usage. Admins of Claude Enterprise organizations meet this billing arrangement when they migrate to Claude Desktop on a third-party provider, the deployment known as Claude Desktop on 3P.